**One lookup table of beta names per cloud, or one for all?**

*I maintain a routing layer that sends Claude requests to several providers. Should my config map each beta to a provider-specific identifier?*

No mapping of names is needed. A Claude beta has the same name on every platform that accepts it. Your config should record two other things per platform: whether it accepts that beta at all, since not every platform accepts every beta, and where the name goes in the request. Claude Platform on AWS, Microsoft Foundry, Google Cloud and Claude in Amazon Bedrock (`bedrock-mantle` endpoints) all take the names in the `anthropic-beta` header, as the Claude API does:

```
anthropic-beta: thinking-binding-controls-2026-08-01
```

Amazon Bedrock's InvokeModel API differs: it reads them from the request body's `anthropic_beta` array.